**Cleaning user-supplied names before an upload**

Names that end users type, like `What next?.txt` or `"draft" notes.md`, can't be passed straight to the Files API. The question mark and the double quote are both banned, along with `*`, `|`, `:`, `<`, `>`, the slash and the backslash, and any Unicode character from 0 to 31. An empty name or one longer than 255 characters fails too. Stripping those characters and trimming the length avoids the 400 response, which the API reports as Invalid file name.